**Enabling MCP events in Claude Code**

MCP events can be switched on in Claude Code from version 2.1.345 onward. The switch is an environment variable named `CLAUDE_CODE_EXPERIMENTAL_MCP_EVENTS`, and the value that enables the feature is `1`. If MCP events stay off after you set it, check the version and where the variable lives: project settings and local settings are both disregarded for it. In Windows PowerShell:

```powershell
$env:CLAUDE_CODE_EXPERIMENTAL_MCP_EVENTS = "1"
claude
```